**Q: A teammate told me `add-guard-protection` in the Arcjet plugin is for code that doesn't sit behind an HTTP route, but that we shouldn't use it anymore. True?**

Your teammate is correct on both points. The `add-guard-protection` skill in the Arcjet plugin for Claude adds Arcjet Guard protection to AI agent tool calls, background jobs, queue workers and other non-HTTP code paths. It is also deprecated: the plugin's Claude marketplace listing says to use the `arcjet` skill instead. That replacement names AI agent tool calls, background jobs and queue workers among its own targets, and it adds Arcjet security protection to HTTP routes and MCP servers as well.